A status-page write-up for a single pull request needs an account of what landed and how it was verified, and it may also include a table of commits. The narrative comes from the PR's body, fetched with `gh pr view <n> --json body`. The commit list comes from `git log --oneline <base>..<branch>`, which is run if a commit table is going to appear. Claude is directed to these commands by the project-artifact skill in anthropics/claude-plugins-official.